Metadata about publicly accessible Model Context Protocol (MCP) servers has one official central home, supported by trusted ecosystem contributors such as Microsoft, PulseMCP, GitHub, and Anthropic. That home is the MCP Registry. Developers who build on it today should plan for instability: until general availability arrives, the service remains a preview, and its data may be reset or its behavior may change in breaking ways. Bug reports and other issues go to the issue tracker of the modelcontextprotocol/registry repository on GitHub.